**Q: I've tried using AI to adapt materials for different learners, and the quality is hit or miss. Does the Claude Academy educator course cover how to get better results?**

That is the job of the Description-Discernment loop, taught in "AI Fluency for pK–12 educators" on Claude Academy. The loop pairs two competencies of the 4D Framework (Delegation, Description, Discernment, Diligence) and is applied to creating high-quality outputs. One stated learning outcome is using it to create and evaluate differentiated instructional materials. In the part called "Using AI responsibly," you practice context-rich prompting and critical evaluation on the kinds of tasks you face every day.